`open /data/tls.key: permission denied` is the error with which the proxy of an MCP tunnel on Claude Platform (research preview) exits when it cannot open its TLS key. The cause is a key file with mode `0600` combined with a proxy container that runs non-root. Change the file mode to resolve it:

```bash
chmod 644 data/tls.key
```